**For a Zoom Team Chat webhook, I assumed I just HMAC the request body and compare the hex digest to the signature header. Is that right?**

Not quite. In the pattern from the Team Chat samples reference of the partner-built Zoom plugin for Claude, the hashed message also includes a `v0:` prefix and the request timestamp, and the digest gets a `v0=` prefix before comparison:

```javascript
function verifyWebhook(req) {
  const signature = req.headers['x-zm-signature'];
  const timestamp = req.headers['x-zm-request-timestamp'];
  const message = `v0:${timestamp}:${JSON.stringify(req.body)}`;

  const hash = crypto.createHmac('sha256', SECRET_TOKEN)
    .update(message)
    .digest('hex');

  return signature === `v0=${hash}`;
}
```

The algorithm is HMAC with SHA-256, keyed by `SECRET_TOKEN` and output as hex. The function returns true only when `x-zm-signature` equals `v0=${hash}`.